Jun administers Windows servers and types quick commands into Claude Code's input box by starting them with `!`. Claude Code runs those commands directly and adds them to the session. His machine has Bash installed, and his PowerShell syntax keeps landing in Bash.

The `defaultShell` setting chooses which shell runs `!` commands. It accepts `"bash"` or `"powershell"` and can go in any settings file: user, project, local, or managed. The default is `"bash"`, except on Windows when Bash isn't available, where it is `"powershell"`. Because Jun has Bash, he needs to set the key himself:

```json
{
  "defaultShell": "powershell"
}
```

The `"powershell"` value works only while Claude Code's PowerShell tool is on, so he also sets `CLAUDE_CODE_USE_POWERSHELL_TOOL=1`.